An operations engineer is adding a research-agent container to her platform and needs a simple way for the orchestration layer to tell whether the process is alive. She also needs to know which port to point it at. The research-agent image in `claude_agent_sdk/hosting/` of Anthropic's claude-cookbooks repository answers both. It listens on port 8000 and exposes an endpoint meant as a liveness check for orchestration:

```
GET  /health
     → 200 {"status": "ok"}
```

She configures the check to send `GET /health` to port 8000 and to expect a 200 response with the body `{"status": "ok"}`. Because this endpoint is part of the interface contract that the local Docker, Modal and Kubernetes tiers all conform to, the same check applies whichever tier she deploys.